Operators who stop an agent to investigate it may assume that its session files wait safely until they return. On a self-hosted Claude Managed Agents server that assumption can fail: a session that has passed its idle limit can lose `/workspace` soon after the unpause. The cause is idle time, which can keep running through a pause. On Docker Compose the limit comes from `CMA_SANDBOX_WORKSPACE_KEEP`, and on Kubernetes the relevant setting is `dispatcher.retentionDays`, whose days restart only if the dispatcher recorded the pause.